**Declared in the request, absent from the context**

A tool can be part of a Claude API request while staying out of the model's context. In this Python list, `get_forecast` waits for a `tool_addition` content block to surface it, whereas `get_weather` has no such marking:

```python
tools = [
    {"name": "get_weather", "description": "Get weather",
     "input_schema": {"type": "object", "properties": {"city": {"type": "string"}}}},
    {"name": "get_forecast", "description": "Get 5-day forecast",
     "input_schema": {"type": "object", "properties": {"city": {"type": "string"}}},
     "defer_loading": True},
]
```

The behavior applies under the mid-conversation tool changes beta, which supports Claude Sonnet 5.5 among other models but not Claude Sonnet 5. The field responsible is `defer_loading`.